**Is Claude's memory only for regular chats, or does it work in Cowork too?**

It works in both. A Claude changelog entry titled "Memory now works across chat and Cowork, and you decide what is in it" announced that the Memory feature covers chat as well as Cowork in the cloud. The title carries a second point: the user determines what the memory contains. Claude lists what it remembers under Topics in Settings > Your Claude, and any item there can be edited or deleted. The entry's wording for the Cowork side is specifically "Cowork in the cloud."